**Okay, this puzzles me. If a field is named something like f1_2, how on earth does Claude know what goes in it?**

It looks at the page. When field names are cryptic, the `/pdf-viewer:fill-form` command in Anthropic's PDF Viewer plugin tells Claude to call the `interact` tool with `get_screenshot` for each page that has fields. Claude then reads the visual label printed next to each field's bounding box to work out what the field is, and afterward fills it by its machine name. In the command's W-9 example, a screenshot of page 1 shows that `f1_1` sits next to "Name", `f1_2` is "Business name", and `c1_1` is the "Individual" checkbox.